**Is there a special "resume" or "reauth" call for a Managed Agents session that hit the unattended time cap on Claude Platform on AWS?**

What you send is an ordinary user-role event, and any user-role event works. On Claude Platform on AWS, a Managed Agents session can run autonomously for at most 6 hours. "Autonomously" here means that the session receives no user events during that time. At the limit the session needs reauthentication, and a user-role event is how you continue it.

Suppose you start a long research session at 18:00 and send nothing further. By midnight it needs reauthentication, and your application continues it by sending an event with the user role. This limit is one of three Managed Agents differences between Claude Platform on AWS and the first-party Claude API.